**`kubectl -n mcp-tunnel get pods` after stopping a compromised tunnel**

This command is the last of the Helm stop commands for a compromised Claude Enterprise MCP tunnel stack, and it shows which pods remain:

```bash
kubectl -n mcp-tunnel get pods
```

If it lists a tunnel pod, run the stop commands again. Only two kinds of pod can stay: the `mcp-tunnel-setup` pods of a failed setup Job, until you delete the stored credentials, and, with Argo CD, finished pods of the `mcp-tunnel-cert-renew` CronJob.